**`agent()`, `pipeline()`, and `parallel()` in a saved workflow file**

`agent()`, `pipeline()`, and `parallel()` are the functions a Claude Code dynamic workflow script uses to orchestrate subagents. `agent()` spawns one subagent. `pipeline()` runs one subagent per item in a list. `parallel()` runs a set of agent tasks at the same time and waits for all of them. These calls appear in the script body, which is plain JavaScript with top-level `await`. In a saved workflow file in `.claude/workflows/`, that body follows a `meta` block.